**The schema looks valid, yet the Java SDK says no**

If the Claude Java SDK refuses a structured outputs schema before any request goes out, and the Claude API would take that same schema, look at the SDK version: an outdated one may be the cause. The refusal comes from local validation, the check that `outputConfig` runs on the schema derived from a class. For compatibility issues of this kind, a second argument disables it. With a response class named `BookList`:

```java
import com.anthropic.core.JsonSchemaLocalValidation;
// ...
.outputConfig(BookList.class, JsonSchemaLocalValidation.NO)
```

The argument is `JsonSchemaLocalValidation.NO`.